Someone triaging dozens of tickets would rather keep both hands on the keyboard than reach for the mouse to claim each one. The Canopy build plan, the specification for a JIRA-like app at `prompts/canopy/BUILD_PLAN.md` in Anthropic's archived repository anthropics/riv2025-long-horizon-coding-agent-demo, defines seven shortcuts for the issue detail panel, the view that shows a single issue:

```
Escape: close panel
E: edit summary
M: assign to me
A: open assignee dropdown
L: open labels dropdown
P: open priority dropdown
C: focus comment input
```

Under this design, the triager presses M to take an issue, or A to pick another assignee. P opens the priority dropdown, L opens labels, C puts the cursor in the comment input, and E edits the summary. Escape closes the panel when the issue is handled.